During long online workshops, the facilitator role sometimes passes to a colleague and attendees rename themselves, and the training company's developer, Ikechukwu, wants his Linux bot's records to keep up. The Zoom plugin's "Session Join Pattern" example for the Zoom Video SDK groups three callbacks under "Host/manager events" in `BotDelegate`, its class that overrides `IZoomVideoSDKDelegate` to receive session events:

```cpp
virtual void onUserHostChanged(IZoomVideoSDKUserHelper* pUserHelper, 
                              IZoomVideoSDKUser* pUser) override;
virtual void onUserManagerChanged(IZoomVideoSDKUser* pUser) override;
virtual void onUserNameChanged(IZoomVideoSDKUser* pUser) override;
```

Every one of them receives a single `IZoomVideoSDKUser*`. The signatures differ in one place: `onUserHostChanged` also takes an `IZoomVideoSDKUserHelper*` as its first argument, while `onUserManagerChanged` and `onUserNameChanged` take only the user. Ikechukwu declares the three with these exact parameter lists and puts his record updates in their bodies.